**A teammate insists Claude Opus 4.8 accepts only the newer computer use toolset and only one fixed screen size. Is either claim right?**

Neither is. Claude Opus 4.8 supports computer use through two identifiers:

- `computer_toolset_20260801`, which is a toolset
- `computer_20251124`, which is a tool version

Screen size isn't fixed either. Computer use capability on Claude Opus 4.8 works across image resolutions, and the constraint is an upper limit: the maximum resolution is 2576px / 3.75MP. Within that range you choose what to send. If you want a starting point, Anthropic's internal computer use testing shows that images sent at 1080p give a good balance of performance and cost.